While containerizing scheduled jobs for a florist delivery app, a developer mounts a volume for a checker's progress file and sees different failures depending on the mount. She wants the exit code alone to tell her where to look.

The checker is `axt-verify`, Anthropic's verifier for the Access Transparency transparency log (beta) on Claude Platform. It keeps its last checkpoint and progress in the `--state` file, and it distinguishes reading trouble from writing trouble.

Exit status `2`, a usage or configuration error, appears when the state file cannot be read or belongs to another origin (each organization's log has a fixed origin string). A missing or malformed flag also gives `2`, as does an unset `ANTHROPIC_COMPLIANCE_ACCESS_KEY`.

Exit status `3`, an incomplete run, appears when the state file or a `--save` file could not be written.